**Tool names in the spArxx.io connector?**

The spArxx.io connector, listed in the Claude marketplace for zero-knowledge blockchain timestamping, exposes six tools:

- `create_timestamp`
- `get_balance`
- `get_evidence`
- `get_pricing`
- `list_evidence`
- `verify_certificate`

These tools are available over MCP, the open standard Claude uses for secure, authenticated tool access. spArxx.io says the connector lets an AI register timestamps, check the user's balance, retrieve receipts and verify blockchain anchors during a conversation. Connecting gives the AI access to the six tools, though a human still provisions the spArxx.io account behind the connection.